An engineering manager, Fatima, was told that skills are turned off for her company, yet a developer on her team still runs a skill from his laptop in Claude Code. She suspects a misconfiguration, but the behavior fits how the setting is defined.

The Claude Compliance API endpoint `GET /v1/compliance/organizations/{organization_id}/settings` returns the boolean `skills_enabled`. It reports whether members can use skills in Claude, and whether Claude Code can sync skills and plugins from Claude.

When the value is false, two exceptions remain. Claude Code can still use skills and plugins that are on a member's computer, which explains what Fatima saw. Plugins can also still work in some organizations. A false value therefore should not be recorded as "no skills or plugins run anywhere".